**"This promotion is not available for your account" for former Claude subscribers**

"This promotion is not available for your account" can appear even when a Claude user has no active subscription. Having been a paid subscriber in the past is one of the two causes of this error, the other being an active paid subscription. A lapsed subscriber has already tried a paid plan, while Claude coupons and promotions are generally available only to users doing so for the first time.